**Model selection comes last in Claude API cost cutting**

Model selection, meaning a change to which Claude model a product runs, belongs at the end of a cost-cutting effort on the Claude API. It directly constrains the product's intelligence ceiling, the level of capability the product can reach. Four other levers offer free wins and should be used first when there is a budget to hit: prompt caching, batching through the Batch API, input and output token management, and agent-loop efficiency. Working through them before touching the model keeps that ceiling as high as possible.